Darnell, a junior web developer, is sent a plugin marketplace by someone in a coding forum. He assumes that a Claude Code plugin is only a bundle of text, so he expects to click through the confirmation without reading it.

The confirmation tells him otherwise. Claude Code 2.1.325 (November 13, 2026) reworded three messages: the confirmations for adding a marketplace, the prompts that recommend a plugin, and the warning shown when a plugin is installed. From that version, each said that plugins can run code on your computer, with access to your files and shell.

Installing a plugin therefore means allowing someone else's code onto his machine. Darnell reads the message, finds out who publishes the marketplace and the plugin, and confirms only if he trusts them with that access.